With 400 test cases ready, the developer of a calendar assistant on the Claude API is about to launch the whole eval. A trial on a small batch gave a lower pass rate than expected, and it is unclear whether the assistant or the scoring function is at fault.

Two quick checks test the grader, the function that turns an output into a score.

First, read a handful of the outputs that it marked wrong. If more than roughly one in ten look like grader errors, such as a correct meeting time rejected for its formatting, fix the grader before any full pass.

Second, run the grader twice on the same output. A changed result means there is grader variance on top of model variance. A grader does not have to be deterministic, but when it is not, that variance must be measured and reported.